Halfway through configuring an agent that reconciles volunteer shift rosters for a food bank, a developer stalls at the field `permission_policy`. She knows the agent needs to read and edit files, but she has no basis for choosing a value.

Claude Managed Agents has a recommended setup that settles it: enable the prebuilt tools through `agent_toolset_20260401`, use `auto` as the toolset's permission policy, and keep `web_fetch` and `web_search` disabled. Placing the policy in `default_config` applies it to all tools:

```json
{
  "type": "agent_toolset_20260401",
  "default_config": { "enabled": true, "permission_policy": { "type": "auto" } },
  "configs": [
    { "name": "web_fetch", "enabled": false },
    { "name": "web_search", "enabled": false }
  ]
}
```

The two `configs` entries are needed because the toolset otherwise enables both web tools along with the rest. Roster work uses local files, so they remain off until some job requires one of them.